Turning a generalist into a specialist is the central idea of Anthropic's on-demand webinar about Skills. A user who wants Claude to run complex, repeatable workflows fitted to their own needs, drawing on their own tools and processes, rather than only hold a conversation, is the person the webinar addresses. The mechanism it presents for making that shift is Agent Skills.